Liron Levin, an engineer at the cloud security company Wiz, tried migrating the Python PDF library pypdf to Go with Claude Code on a Saturday. Anthropic's customer story reports that basic functionality was working against hundreds of test PDFs within one hour of prompting. After roughly ten hours of iterative development, the new Go library handled all 500 of his pathological test cases. When Levin evaluated tools for the project, Claude Code's contextual understanding was the differentiator.